**Q: I turned on compaction in the Python tool runner, my agent reached about 9,000 tokens per request, and nothing was summarized. Is it broken?**

If you left the threshold unset, your conversation is far below it. In the `compaction_control` parameter of the Anthropic Python SDK tool runner (`client.beta.messages.tool_runner`), the optional `context_token_threshold` field sets the token count that triggers compaction, and it defaults to 100,000. To compact earlier, set a lower number, as the Claude Cookbook tutorial of November 24, 2025 did:

```python
compaction_control={
    "enabled": True,
    "context_token_threshold": 5000,
}
```

Once usage exceeds the threshold, the history is replaced by a summary. This SDK feature needs version 0.74.1 or later, and server-side compaction is recommended for Opus 4.6.